**Q: If one cache breakpoint already works in my Claude API request, why would anyone add more? Is it a paid extra?**

A: Extra breakpoints are free. A breakpoint is a `cache_control` marker on a block, and adding more of them doesn't increase your costs. Charges depend on what content is actually cached and read, plus regular input tokens for anything uncached.

What you gain is control over which sections can be cached independently. Suppose your tool definitions rarely change but a context block in the system prompt is refreshed daily. Giving each its own breakpoint lets you cache sections that change at different frequencies separately. A request can define up to 4 cache breakpoints.